# How to map a Zoom Phone onboarding flow to classic scopes

An integration that onboards staff onto Zoom Phone touches several kinds of API. The Zoom plugin for Claude (`partner-built/zoom-plugin` in anthropics/knowledge-work-plugins) has, in its oauth skill, a classic OAuth scopes reference that names the APIs associated with each scope, or named permission. Work through the flow and note where each API appears.

**Step 1: Add the people.** Look for "Batch add users" under `phone:write:admin`. Related administrative entries there update phone account settings, user policy and group policy, update phone roles, and manage role members and targets. Setting templates, alert settings, external contacts and directory backup routing rules are managed through the same scope.

**Step 2: Configure each user.** `phone:write` is associated with "Assign a phone number to a user", "Assign calling plan to a user", "Update a user's profile" and "Update a user's profile settings". It also covers unassigning a number, updating or unassigning a calling plan, and adding, updating or deleting a user's shared access setting.

**Step 3: Provide hardware.** Return to `phone:write:admin` for "Add a device", "Assign an entity to a device" and "Reboot a desk phone". Updating or deleting a device, unassigning an entity, managing provision templates and deleting a firmware update rule are listed alongside them.

**Step 4: Prepare locations.** Phone sites and site settings are created, updated and deleted under `phone:write:admin`. That scope also handles common areas, with their pin codes and activation codes, and Zoom Rooms under a Zoom Phone license, for example through "Assign calling plans to a Zoom Room".

Steps 1, 3 and 4 therefore rely on APIs from the `phone:write:admin` list.